**I've been writing Claude Code slash commands for a while and want to go beyond one-shot prompts. Which multi-command patterns does Anthropic's command-development skill name?**

The `advanced-workflows.md` reference of the command-development skill (in the plugin-dev plugin of Anthropic's `claude-plugins-official` repository) sorts them into groups. Under multi-step command patterns it presents three: the sequential workflow command, which guides a user through a multi-step process; the state-carrying workflow, which maintains state between invocations; and conditional workflow branching, where a command adapts based on conditions. Its command composition patterns include command chaining, for commands designed to work together, and the pipeline pattern, for commands that process output from previous commands. Each of these five comes with an example command written in Markdown with YAML frontmatter.